A ticket-resale marketplace uses Claude Platform on AWS, and its cloud administrator notices that a contractor can choose Admin when signing in to the Claude Console. The contractor's IAM policy allows `aws-external-anthropic:*`, and the only control so far is a note asking contractors to pick Developer.

The wildcard is the cause. Console sign-in needs the `aws-external-anthropic:AssumeConsole` permission, and a statement that allows it without a role condition permits both Console roles, Admin and Developer.

The fix is to allow `AssumeConsole` only in an IAM statement carrying a condition on `aws-external-anthropic:Capability`, whose value is `admin` or `developer`. For the contractor she uses `developer`. Adding that statement isn't sufficient while the wildcard remains, so she also narrows or removes every other statement that allows `AssumeConsole`, including the `aws-external-anthropic:*` one.